**Our inspector knows the part is wrong but couldn't point to a spec or drawing callout. What will the root cause skill in claude-for-manufacturing do with that report?**

It will block. Under the NCR (nonconformance report) contract in the claude-for-manufacturing plugin of anthropics/claude-plugins-official, the `root-cause-capa` skill stops whenever `requirement_cited`, the field holding the violated requirement, is null. The reason depends on the companion flag `requirement_not_locatable`.

When the flag is true, `root-cause-capa` blocks with a pointer back to `ncr-writeup`, the skill that emits the NCR, because "Nonconformance is always against a requirement". When the flag is false, it blocks because the producer did not follow its own rule: a null `requirement_cited` is allowed only with that flag set.